**Q: MCP over STDIO. How do I cancel one request without killing the process?**

Send a `notifications/cancelled` notification that references the ID of the request you want to stop. SEP-2575, the Final Model Context Protocol proposal for stateless MCP (created 2025-06-18), makes this a MUST for STDIO clients. All traffic on STDIO travels over one shared channel, so no stream belongs to a single request and there is nothing to close individually. HTTP clients have a separate SSE response stream for each request and cancel by closing it. The proposal is preserved as a historical record, and the current MCP specification holds the authoritative requirements.